A game studio shares one Kubernetes cluster among many services. Its Claude Platform MCP tunnel (research preview), installed with the Anthropic Helm chart, only has to reach a level-asset server, and the platform engineer wants its outbound connections limited accordingly.

The chart has NetworkPolicy settings for this. Ingress to the proxy pod is already denied by default, through `networkPolicy.ingress.enabled: true`. Restricting egress is an additional step in `values.yaml`:

```yaml
networkPolicy:
  egress:
    enabled: true
```

He then populates `networkPolicy.egress.mcpServers` with pod label selectors or CIDR ranges that cover the upstream MCP servers, in this case the asset server. Traffic from cloudflared, the container that connects to the tunnel edge, is allowed separately through `networkPolicy.egress.cloudflaredEgressCIDRs`, so that connection does not belong in the MCP server list.